Whatever message a browser driver's member throws goes straight to the model, with nothing removed, and the run carries on afterwards. That is true of `ToolError` and of ordinary exceptions in `browser_toolset_20260801`, the beta browser toolset in the Anthropic TypeScript SDK. Write constant wording, keep file paths and URLs out of it, and do not pass along `String(err)`; treat the `download_failed.error` field the same way. One error type does halt the run by propagating, because it means your own code or options are wrong. It is named `ToolsetUsageError`.